`anthropic.request.service_tier` and `anthropic.response.service_tier` are string attributes of the `anthropic.messages.create` OpenTelemetry span for a Messages API request, emitted by the Claude API and the Anthropic SDK. The request attribute copies the request's `service_tier` and is absent when the request doesn't set that field. The response attribute names the service tier that served the request, and its value is the response's `usage.service_tier`.